A community organizer watching a project run on Anthropic's Long-Horizon Coding Agent Demo wants a dark mode added and asks how requests get picked. Everything happens in GitHub issues. She opens an issue describing the feature. Other users then vote on it with reactions, and those votes decide priority. Popularity alone does not start a build, however: an authorized user must approve the issue by adding a reaction, and the people who can approve builds are the GitHub usernames listed in the `AUTHORIZED_APPROVERS` variable. An issue poller runs every 5 minutes, detects the approved issues and sorts them by votes. From there, the agent builder workflow invokes AWS Bedrock AgentCore to start the Claude agent on the work.